Tomás is coding a browser app for panel debates with the Zoom Video SDK. Two panelists appear in high definition without trouble, but when he tries to show the third at the same quality, the call fails with an error.

He has reached a limit described in the HD Video Resolution guide of the partner-built Zoom plugin, found in Anthropic's knowledge-work-plugins repository. According to the guide, the Video SDK enforces strict limits on how many HD streams run at the same time:

- **720p:** a maximum of 2 streams. Attempting a third results in `Errors_Wrong_Usage`.
- **1080p:** only 1 stream. Just one 1080p video can be rendered at a time.

To fix the debate layout, Tomás keeps no more than two panelists at 720p and subscribes to the others at a lower quality, for example:

```javascript
await stream.attachVideo(userId, VideoQuality.Video_360P);
```